**Q: Our services call several different Claude models, and I've been opening each model's overview page to track end-of-life dates. Is there a single list instead?**

There is. The Claude Platform "Model deprecations" page gives the lifecycle status and the retirement commitments for every Claude model, so one page covers your whole fleet:

https://platform.claude.com/docs/en/about-claude/model-deprecations

Claude Sonnet 5 shows what those two pieces of information look like. Its status is Active (legacy), meaning it is still available, although you should consider migrating to Claude Sonnet 5.6. Its retirement commitment is "not sooner than June 30, 2027," which sets the earliest possible date and not a fixed shutdown day. Use the deprecations page to check status and commitments for your other models.